User profiles map one-to-one to end customers on Claude Platform. When the end customer is a company, the company as a whole gets one user profile, and the people who work there don't each get their own. Every Claude API request you make for anyone at that company carries the same user profile ID, which lets Anthropic attribute the traffic to that customer. Requests that count as your own usage need no user profile at all.